**Pane (Claude Code mods)**

A pane is an area of the Claude Code interface that a mod, a plugin with hook code, opens and fills. Its position depends on the terminal. In a wide fullscreen terminal, the pane is a sidebar beside the transcript. In any other case, for example a narrower terminal, Claude Code shows it as a framed region above the prompt.